Claude Cowork creates documents from unpolished starting material. For presentations, it can build slide decks from rough notes or meeting transcripts. For reports, it can turn messy inputs, such as voice memos and scattered notes, into polished documents. Cowork is the part of Claude that takes on complex, multi-step tasks and executes them on your behalf, and it is included in the paid Pro, Max, Ultra, Team, and Enterprise plans.